Midway through a long reply from a Claude support chatbot, a customer clicks to another page and comes back a minute later. They should find the entire answer waiting, which requires the application to have saved the full response. Had they stayed, they would have watched words appear as if typed live, since the front end shows each chunk of text on arrival. Immediate display of chunks and saving of the complete reply are the last two steps of implementing streaming.